**Q: We were going to name our Claude Tag bundles after teams. Good idea, or is there a better convention?**

Naming by capability is usually better. A Claude Tag bundle is a named set of connectors, repositories, and other access, and its name is what you'll be reading when you decide which bundles a Slack channel should get. Names that say what's granted, such as `data-readonly`, `github-write`, `monitoring`, or `gtm-tools`, still make sense when several teams share the same bundle.

Team names have their place. Something like `devprod-team` works when the thing you intend to reuse is one team's entire set of access as a unit.